# Troubleshooting: Claude's UI Changes Don't Match the Design

**Symptom.** Claude reports a UI task complete, but the screen differs from the mock (the design image to be matched), and you are the first one to notice.

**Likely cause.** The session has no feedback loop for visual work. Claude Academy's AI-native SDLC playbook uses that term for a way for Claude to verify its own work, whether by tests, a build, or a screenshot diff, so that it fixes its mistakes before an engineer sees them. If you run the session, setting up the loop falls to you.

**Check 1: Can Claude see the result?** A feedback loop has no prerequisites, and its basic infrastructure is a test suite and a build that run locally with one command each. UI work adds a crucial requirement: a browser tool, or a screenshot utility wired in via MCP (Model Context Protocol). Supply one of the two.

**Check 2: Does Claude have the mock?** The visual check is a comparison, so give Claude the mock along with the tool.

**Check 3: Is the target quantifiable?** State a goal that Claude can check without asking you. For visual work, write something like "the screenshot matches the attached mock." If the same task has backend parts, give them checkable targets too, such as "the endpoint returns 200 with the new field" or "All tests in test_status.py pass."

**Check 4: Did you let it iterate?** The cycle is implement, screenshot, compare, and adjust. A mismatch on the first screenshot is not a failure of the setup, because two or three rounds is normal. The result should improve with each round.